Monday's on-call engineer at a fitness app company finds five write-ups that a Claude monitoring agent produced over the weekend. Two look like noise, one concerns how a screen behaves for customers, and two are real bugs.

Claude Academy's AI-native SDLC playbook gives this queue to the service owner or on-call engineer, with three choices per finding: fix now, schedule or dismiss. Product-facing findings, like the screen question, are routed to the product owner. Dismissing the two noisy ones has a use, since dismissals tune the control bands (the ranges around a metric's normal level that trigger Claude) and help reduce noise. When a fix ships, the team adds an eval for the incident, following the playbook's continuous evals play, to protect against such issues going forward. In the playbook's example, the eval gives the agent the request that led to the incident and fails if the cache that the incident removed is gone.